**Claude in Chrome from the web and from a phone**

Claude in Chrome is the extension that lets Claude work in your own Chrome browser. To use it from the web, Chrome needs to be open with the extension signed in. A connected computer isn't required unless your organization requires trusted devices, or you have the legacy layout whose message box shows **Chat** and **Cowork**. To use it from your phone, the conversation needs a connected computer, but the desktop app doesn't have to be open.